Making a first API call and picking a model each have a lesson near the start of the Claude Academy course Claude Platform 101. Those lessons are named "Your first API call" and "Choosing the right model", and they come after an introductory lesson called "What is the Claude Platform?". All three sit in the course's opening part, which carries the same name as that introductory lesson.